Reusing a single thinking setting across every way of calling Claude doesn't work. This Messages API fragment, valid on models that support adaptive thinking, lets Claude determine whether and how much to think:

```json
"thinking": {"type": "adaptive"}
```

In one other place, `"adaptive"` is refused with a 400 error: OpenAI SDK compatibility. In a second place, no `thinking` field is available, and the platform turns on adaptive thinking by itself, or extended thinking with a fixed, unchangeable token budget for Claude 4.5 models. That second place is Claude Managed Agents.